Sales of a point-of-sale app for cafés began in Zurich and Spain and are now expanding to Cape Town and the UAE. The developer copies the same Claude configuration to each new AWS region and wants to know where the European routing option still applies.

For the Messages API on Claude in Amazon Bedrock (`bedrock-mantle`), EU is an inference profile, which routes across multiple regions within one geography. All eight European regions offer it alongside Global: `eu-central-1` (Frankfurt), `eu-central-2` (Zurich), `eu-north-1` (Stockholm), `eu-south-1` (Milan), `eu-south-2` (Spain), `eu-west-1` (Ireland), `eu-west-2` (London), and `eu-west-3` (Paris).

The new markets are different. `af-south-1` (Cape Town), `me-central-1` (UAE), and `il-central-1` (Tel Aviv) offer only Global, which routes dynamically across all available regions. Those deployments need the Global type.